A tools developer named Marco is adding an "Open in Claude" button to his team's internal server dashboard. Some rows list only a machine name, while others also have a port and a project directory. He wonders how much he must collect before he can build the button's address.

The button can use a Claude Desktop SSH link, a `claude://code/new` link that opens the page for starting a new Claude Code session on a remote machine. It takes four parameters, and only the first is required:

* `ssh_host`: `host` or `user@host`
* `ssh_port`: a port number from 1 to 65535
* `ssh_folder`: a folder on the remote machine
* `q`: URL-encoded text for the prompt box

Marco can therefore generate a link for every row from the machine name alone and append the other three when he has values. Users need Claude Desktop v2.110.0 or later.